**Following a thread from creation to termination**

A thread in a Claude Managed Agents (beta) multiagent session is created, starts activity, can go idle or be rescheduled after a retryable error, and can be terminated. The session stream reports each of these, so a client can keep a per-thread record without opening child streams. The events are `session.thread_created`, `session.thread_status_running`, `session.thread_status_idle`, `session.thread_status_rescheduled` and `session.thread_status_terminated`. All five include `session_thread_id` and `agent_name`, which tell the client which record to update.